Picture a coding agent allowed two consultations per turn that tries for a third. With the Claude Messages API's beta advisor tool and `"max_uses": 2`, the executor model gets no new guidance from the advisor model on that attempt or on later ones in the same turn, but it keeps generating and the request itself doesn't fail. What appears in place of advice is an `advisor_tool_result_error` whose `error_code` is `"max_uses_exceeded"`.